Adding `session_thread_id` to a `user.interrupt` event narrows the interrupt to one thread of a Claude Managed Agents (beta) multiagent session. In this Python example, `thread_id` holds the target thread's ID:

```python
client.beta.sessions.events.send(
    session.id,
    events=[{"type": "user.interrupt", "session_thread_id": thread_id}],
)
```

The primary thread is a special case when dynamic workflows are on. An interrupt that names it has the same effect on open workflow runs and their threads as an interrupt that carries no `session_thread_id` at all.